**Tools that install beside their tokens, under srt on Windows**

Pulumi and Fly install themselves in the same place as their token files. When Anthropic Sandbox Runtime (srt) gives sandboxed commands read access to a Windows profile (alpha), it excludes just the file in that situation: `.pulumi\credentials.json` for Pulumi and `.fly\config.yml` for Fly. Other tools' tokens are covered by file or by directory, among them `.supabase`, `.railway`, `.oci`, `.kaggle`, `.s3cfg`, `.boto`, `.databrickscfg`, `.pgpass`, `.gem\credentials`, Composer's `auth.json`, and the doctl and GitHub Copilot locations. These entries belong to the grant's protected paths, which are explicitly denied to the sandbox group.